Pull requests for a parking-payment app get evaluated automatically all afternoon, while the log of the team's prompt-screening service shows nothing about them. The developer suspects a broken endpoint.

The endpoint is fine. Inference hooks send a Claude Enterprise organization's governed requests to its AI security server for a verdict, but some features that Anthropic runs make model calls of their own, and those calls aren't governed. They include Claude Approvals (beta), Claude Security scans (beta), Code Review (research preview) and smart reports. The organization sees the results of the calls, not their transcripts.

The app's team uses Claude Approvals, which evaluates GitHub pull requests and runs the custom classifiers that repositories define. The pull request content, the classifier prompts and the tool calls in those model calls aren't sent to the endpoint, so the developer stops expecting them in the log.